"Where does our information go when we send it to the model?" A data engineer at a brokerage hears this from a colleague while they discuss running Claude on AWS. For Amazon Bedrock, AWS's fully managed service through which Claude can be deployed, Anthropic's financial services guide to building autonomous AI agents gives a three-part answer. Bedrock keeps a customer's data within the customer's secure AWS environment. The information never leaves the customer's control. It also never gets used to train models. The guide states these points under the heading "Ensure security and meet compliance requirements," as part of its case for deploying Claude at enterprise scale with Bedrock. The engineer can pass along all three as the guide's statements about how Bedrock treats customer data.